A revenue analyst needs a query for quarterly bookings. She is unsure which of several similarly named tables to use, where their numbers come from, and whether the data is in good shape. She would rather have Claude work from her company's actual metadata than guess at column names.

The DataHub Cloud plugin, listed in the Claude marketplace on claude.com, covers this kind of work. It lets Claude search the DataHub catalog, trace lineage (the path that data takes from one dataset to another), check data quality, and write SQL grounded in real metadata. All four capabilities run via the DataHub Cloud MCP server.

To get it, she opens the listing at https://claude.com/marketplace/plugins/datahub-cloud and selects "Add to Claude". She can then ask Claude to find the bookings tables, follow their lineage, check their quality, and draft the SQL.